**Three Claude judge models and their trade-offs**

`claude-opus-5-6` is worth its cost as an eval judge when the quality criteria are nuanced enough that a weaker judge would miss the point. `claude-sonnet-5-6` is the balanced middle option. `claude-haiku-5-5` is cheap and fast enough for an eval that runs on every pull request. The choice is the same for a pointwise judge, which scores one output against a rubric, and a pairwise judge, which picks between two outputs. Whichever is selected, it should not be the exact model under test, meaning the model that produced the outputs being graded.